Heavy demand across all of Claude's infrastructure can leave Claude unable to answer a chat message for the moment. In that situation the user may be shown the text "Due to unexpected capacity constraints, Claude is unable to respond to your message. Please try again soon." The condition behind that text is known as a capacity issue, or capacity constraint.